A board-game café wants a rules referee that guests can question at the table. The prototype feeds Claude a few snippets cut from each illustrated rulebook, plus one sample ruling, because the developer fears that longer prompts will be slow. Answers miss exceptions that the snippets left out.

Claude prompt caching makes the fuller prompt practical. Complete long-form material, images included, can go into the prompt without increasing response latency, so embedding the entire rulebook turns it into an interactive knowledge base. The same approach works for books, papers, documentation and podcast transcripts.

Instructions can grow as well. Extensive lists of procedures fit, and 20+ diverse examples of high-quality answers can give better performance than the usual one or two. On the Messages API, the developer places this material first and sets `cache_control` on its last unchanging block.